# Questions and answers: plans and kinds of Claude projects

**Do projects require a paid plan?**
No. All Claude users have projects, and that includes people with free accounts. The cap for free users is five projects.

**Is there more than one kind of project?**
There are two: classic projects and the new version of projects, which is in beta. On Team and Enterprise plans where an owner has turned the new version on, you may create whichever kind you want.

**How do I make sure that I get a classic project?**
Watch for an option called Project coordinator while creating the project. If it appears, turn it off, and the result is a classic project.

**Which kind can I share with colleagues?**
Only classic projects, because the new version (beta) can't be shared. Sharing with other users in your organization also requires a Team or Enterprise plan, and it is unavailable when your admin has turned off project sharing. Where it is allowed, open the project, click "Share project" beside its name, and add people by name or email address. A pasted list of email addresses shares it with many people at once.

**Does Claude Duet work with projects?**
It can work with your projects, and you decide which ones it sees. One limit applies: Claude Duet can't message classic projects.

**How do these limits affect the choice?**
On a plan that offers both kinds, a project that colleagues must join has to be classic, and you should not expect Claude Duet to send messages to it.